"Illegal transition: new to paused" is the exception thrown by a craft-beer distributor's job tracker. Its state machine follows an agent that rewrites hundreds of product sheets, and it was written so that only a working job can become paused.

The tracker follows dynamic workflow runs in Claude Managed Agents (beta), where a run is a bulk job that the agent starts. A status event follows `workflow_run.created`, but it isn't always `workflow_run.status_running`. A run that is idle from the start might get `workflow_run.status_idle` first, which reports the paused state named `idle`. The tracker should allow both moves out of its initial state, here in Python with its own state names:

```python
ALLOWED_AFTER_NEW = {
    "workflow_run.status_running": "working",
    "workflow_run.status_idle": "paused",
}
```

The idle event carries the `workflow_run_id` and doesn't say why the run is paused. The dependable ordering is at the other end: `workflow_run.status_ended` is always a run's last status event.